# Questions and answers on `tres-request-skill-update`

**What makes the feedback skill of the TRES Finance plugin for Claude Code activate?**
Its description names complaints ("something is broken", "the MCP is returning wrong data"), requests ("submit feedback", "report a bug", "request a feature") and praise ("I love this skill"). Someone merely asking how a skill works should not set it off.

**Does it press users for feedback at the end of a session?**
No. Step 0 has Claude ask once, casually, offering to log feedback for the team in 30 seconds. After a refusal Claude is to say "No worries, have a great day!" and stop. A user who does share something gets a light version of the guided flow, without repeat questions, because the prompt is never meant to resemble a mandatory survey.

**How does it know the plugin's other skills?**
It holds a table of 17 known skills, itself included. A maintainer note asks for the table to be updated as new skills join the plugin.

**Which listed skills deal with reports and contacts?**
`tres-report-analyzer` examines TRES report XLSX exports, and `tres-report-advisor` recommends the right TRES report. `tres-import-contacts` brings in contacts from CSV/XLSX, while `tres-export-3rd-party-contacts` writes unidentified counterparties to XLSX.

**Which ones deal with setup?**
Full entity onboarding is `tres-onboarding`, which orchestrates sub-skills. Wallet onboarding is `tres-wallets-upload`, org and platform settings fall to `tres-settings-management`, and `tres-upload-tx-header-validation` checks header naming in bulk transaction CSV files.